# Decision Guide: Does This Claude Cowork Task Call for a Plugin?

A plugin in Claude Cowork is a pre-built toolkit for a role or workflow. Once it is installed, Claude knows the vocabulary, the steps, and the outputs that the workflow expects, which replaces wiring up connectors one at a time and explaining the team's methods again in every session. Not every request needs one.

**First question: does the request depend on the organization's own context?**
Anthropic's Claude Cowork product guide says plugins are worthwhile when the answer is yes, meaning the work draws on the organization's pipeline, playbooks, templates, or customers. When the request is a one-off question or a matter of general knowledge, the guide's advice is to skip the plugin and just ask. Its examples of such requests are "what's MEDDIC?" and "draft a cold email".

**Second question: is one of these signals present?**
The guide names three good signals:

1. The same workflow has to be re-explained to Claude every session.
2. Several tools are touched in sequence, as in pulling from a CRM, drafting in Docs, and sending via Slack.
3. The team has a "right way" of doing the task and wants Claude to follow it consistently.

**If a plugin fits, where does it come from?**
There are two ways to find an existing one. The user can browse the Claude Cowork plugin marketplace, or wait for Claude to suggest a plugin when it notices that a request would benefit from one.